`web_fetch_20260209` is the first version of Claude Platform's web fetch tool with dynamic filtering, and every later version, including `web_fetch_20260318`, has it too. With dynamic filtering, Claude writes and runs code that trims fetched content before that content is loaded into context. This matters because whole webpages and PDFs consume tokens quickly when only specific information is needed. The capability is available with Claude 4.6 and later models and Claude Mythos Preview. Microsoft Foundry deployments hosted on Azure support only `web_fetch_20250910`, which lacks it.

```python
tools=[{"type": "web_fetch_20260318", "name": "web_fetch"}]
```